Jin sells handmade phone cases and pays for ads on TikTok and on one other platform. He wants Claude to see how both sets of ads are performing.

In the Claude for Small Business plugin this is the job of the `ad-manager` skill, which the plugin's marketplace listing calls "The ads consultant that becomes an ads agent." How it reaches the data depends on the platform. For TikTok, it reads paid-ad performance natively through the TikTok Ads connector. For other ad platforms, it reads performance through a Zapier connection made with `build-connector`, the plugin's skill for linking tools that lack an official connector. Jin therefore uses the TikTok Ads connector for one account and a `build-connector` Zapier connection for the other.